**Q: If an agent prints its environment inside the sandbox, will it see my real token? The agent's scripts have to authenticate to a service, and we're on self-hosted Claude Managed Agents.**

With environment variable credentials, the sandbox holds only a placeholder instead of the real token. This feature of self-hosted Claude Managed Agents is meant for the case you describe: an agent's commands must call a service, and the secret should stay out of the sandbox.

The substitution happens at the egress gateway, which puts the real value into the agent's requests. The service receives the actual credential, while the commands running in the sandbox work with the placeholder.